**Q: Need to pause the bootstrap fetch in Claude Desktop on 3P for a while. Do I have to delete the URL?**

No. Set `bootstrapEnabled` ("Use bootstrap config") to `false`. The bootstrap config URL stays saved, and the app skips the fetch.

```json
{ "bootstrapEnabled": false }
```

The key is a boolean, available since version 1.10628.0, and its default is `true`. While it is on, Claude Desktop on 3P fetches settings from the bootstrap config URL (`bootstrapUrl`) at launch and applies them. To resume, switch it back to `true`, and the saved URL is used again.

Make the change in an MDM profile or the local configuration file, because the app ignores `bootstrapEnabled` in a bootstrap server's response.